**From kind of content to block type**

The nature of the content, rather than its intended appearance, decides which block Claude is told to use in Anthropic's k12-lesson-differentiation skill. A numbered sequence such as a problem set becomes a `list` with `ordered: true`. Two to four parallel items of similar length become `cards`, which must not be used for long or unbalanced items. Term/definition pairs go in a `table` lacking `headers`, while genuine tabular data with column labels gets `headers`. Room for student writing is a `workspace`, sized `small`, `med`, `large` or by a grade-banded default. All are block types of `differentiation.json`.

```
{type: workspace, size: small|med|large, height_pt?}
```